An Android user who would rather not show Claude their schedule can still get help adding an event. Drafting an event or writing one to the calendar can happen entirely through the system UI, with no permission granted. Checking for free slots is another matter, since it means viewing existing events. For that kind of reading, Claude for Android requires the user's calendar permission.